`reply_mode`, the Claude Tag setting for how Claude takes part in a Slack channel, can be null on a channel. According to the Anthropic Terraform provider's documentation for `anthropic_beta_claude_tag_slack_workspace`, null there means the channel stores no reply mode yet. Claude then follows the reply mode chosen in Slack, if one was chosen, and otherwise uses `automatic`. A stored reply mode can be changed but never cleared.